An analyst's chart of how often colleagues open each design project has dropped to zero and stayed there, although people clearly still use the projects every day. She has checked her query twice and finds nothing broken.

Her chart counts `design_project_viewed` activities from the Compliance API feed (`GET /v1/compliance/activities`). That type recorded a read of a Claude Design project's content, with the reader as the `actor`. It is retired: project content reads are no longer recorded, so no new events arrive.

Events of this type may still appear in feeds for reads that occurred while it was active. Her parser should therefore continue to accept `design_project_viewed` when it processes older activity, but the chart cannot show current readership from this type. An empty recent period says nothing about whether anyone opened a project.